On its quick start path, the cold-start-interview skill of the `legal-builder-hub` plugin (anthropics/claude-for-legal) tells Claude to ask only for role and practice area or areas. Everything else in the config is written with `[DEFAULT]` markers. The user can expand on this later with either command below; the first runs the whole interview and the second re-does one part:

```
/legal-builder-hub:cold-start-interview --full
/legal-builder-hub:cold-start-interview --redo <section>
```